**Putting together a checklist for our team: when is it justified to touch Claude's thinking configuration?**

Four situations belong on the list. Thinking is the reasoning that Claude does before answering, and you adjust it on the Messages API when:

1. You want to see how Claude arrived at an answer.
2. Hard questions are coming back with shallow answers.
3. You're paying for more reasoning than routine requests need.
4. You run long agent tasks and your users can't tell what is happening.

Items 1 and 4 concern visibility, item 2 concerns quality, and item 3 concerns cost. By default, Claude thinks when a request calls for it and the response leaves out the text of that thinking, which explains why visibility is a reason to change settings.